The design-space-explore skill in Claude for Manufacturing requires a confirmed variant plan before any CAD variant is generated. It tells Claude to go over the parameters, the ranges, the step or sampling strategy and the resulting variant count, stated plainly, and to get an explicit yes from the engineer before the batch runs. Counts grow fast: five parameters at five values each give 3,125 combinations. The skill names the outcome to avoid directly: "Generating 200 variants nobody asked for is the obvious failure."